**Q: Halfway through the build, Claude Code and I realized the approved plan missed something and the code went a different way. What happens to `plan.md` now?**

Update it, and do so in the same commit as the code that departs from it. That is the rule in Claude Academy's AI-native SDLC playbook for `plan.md`, the committed version of the plan you approved in Claude Code plan mode. Keeping the file current matters because the PR review play in Stage 5: Deploy checks the diff against it. The playbook also suggests considering a hook that enforces synchronization between the plan and the implementation. The hook is offered as an option to consider, while the same-commit update is a step of the play.